**Annotated listing: logging why Claude declined a request in C#**

Five lines of C# record the reason for a refusal, which is a response in which a Claude model declines the request:

```csharp
if (response.StopReason == "refusal" && response.StopDetails is { } details)
{
    Console.WriteLine($"Category: {details.Category?.Raw()}");
    Console.WriteLine($"Explanation: {details.Explanation}");
}
```

*The condition.* Its left half compares `StopReason` with `"refusal"`. Its right half, `is { } details`, succeeds only when `StopDetails` is not null and assigns the object to `details` in the same step. `StopDetails` is the structured object that the Anthropic C# SDK exposes on a refused response.

*The body.* `details.Category?.Raw()` yields the category value, and `details.Explanation` holds the explanation.

*What happens next.* Nothing further happens unless the code has asked for it. A refusal fallback, in which another model serves the declined request, is opt-in, and a request without one ends at the refusal.

*How to opt in.* Code that calls `claude-fable-5-2`, `claude-fable-5-1`, `claude-opus-5-6`, `claude-opus-5-5`, `claude-opus-5`, `claude-sonnet-5-6` or `claude-sonnet-5-5` should add two properties to a beta messages call (`client.Beta.Messages`) by default:

```csharp
Fallbacks = new Default(),
Betas = ["server-side-fallback-2026-07-01"],
```

`new Default()` is how C# expresses the API's `"default"` form. This beta feature is documented only for the Claude API and Claude Models on Google Cloud (Anthropic managed).

*Why refusal handling stays in the code afterwards.* The `"default"` form covers only categories that have a recommended fallback model. A decline in one of those categories is re-served by that model within the same call. A decline in any other category remains a refusal, and the application still has to handle it.